The labels in Tomasz's spreadsheet of support tickets are attached to the wrong rows. He sent the tickets to Claude as one asynchronous job and paired the answers with his list by position.

Results from the Claude Batch API should be matched by ID. In the Claude Cookbook's cost optimization example, claims submitted as CLM-001 through CLM-010 came back in a different order, starting with CLM-005, and `res.custom_id` identified which request each result belonged to. With the Anthropic Python SDK, Tomasz iterates over `client.messages.batches.results(batch.id)`, checks that `res.result.type` is `"succeeded"` before using a result, and reads the response from `res.result.message`. Here `batch` is the finished job returned by `client.messages.batches.create`.

```python
by_ticket = {}
for res in client.messages.batches.results(batch.id):
    if res.result.type == "succeeded":
        by_ticket[res.custom_id] = res.result.message
        print(res.custom_id, res.result.message.usage)
```